Maren is refactoring a billing module in a Claude Code terminal session. The renames are finished, the next task is a tricky bug, and she wants Claude to reason a little harder without opening a menu.

Claude Code has keyboard shortcuts that step the effort level, the setting that trades token spend against capability. In the prompt input, `Shift+Up` or `Ctrl+X =` moves to the next higher level, such as medium to high. `Shift+Down` or `Ctrl+X -` moves to the next lower one. The new level applies only to the current session.

For the two-key form, Maren presses `Ctrl+X`, releases Ctrl, and only then presses `=` or `-`. Terminals such as Apple Terminal don't send `Ctrl+=`.

With a Claude subscription or Anthropic API key, the shortcuts need v2.1.311 or later (v2.1.323 for `Ctrl+X`) in a session that fetches feature flags. Cloud providers have their own requirements.